**Recording whether a part fits its raw material in claude-for-manufacturing**

Whether a part comes out of its raw material is captured in a claude-for-manufacturing geometry estimate by four items: `part_envelope`, `cleanup_allowance` (including the unit and its origin), the boolean `fits`, and a string-or-null `flag` that names what fails to fit or fits only with no cleanup. Together they make up `fit_check`, which may be null, as may `size` (given with units) and `form`, such as bar, plate, round or casting. What cannot be omitted is `material`, worded as on the drawing, and its `source_ref`. The contract groups all of these under the heading Stock.